# Briefing for organization administrators: what developers need from you before Claude Fable 5.2

A developer can change `claude-opus-5` to `claude-fable-5-2` in one line, yet three organization-level answers decide whether the Messages API requests then work. Supply them in this order.

**1. What is our data retention arrangement?** Claude Opus 5 is available under legacy zero data retention (Legacy ZDR). Claude Fable 5.2 requires 30-day retention, and it is unavailable under Legacy ZDR without express authorization from Anthropic. On the Claude API, a request from an organization or workspace lacking 30-day retention fails with a 400 `invalid_request_error`. If Legacy ZDR applies, settle this first: enable 30-day retention for the workspace, or ask your Anthropic account team to confirm eligibility.

**2. How much capacity do we have?** Claude Fable 5.2 does not share Claude Opus 5's rate limit. Its limit is separate, and token limits are lower at every tier. Compare them with real traffic before any production cutover.

**3. Do we use customer-managed encryption keys (CMEK)?** The answer changes what developers write, for two reasons. Claude Fable 5.2 rejects forced `tool_choice` (`any` or `tool`), which Claude Opus 5 accepts. It also lacks structured outputs in CMEK organizations, where Claude Opus 5 has them.

| Need on Claude Fable 5.2 | Without CMEK | With CMEK |
|---|---|---|
| Replace forced `tool_choice` | `auto` with an explicit instruction and `strict: true` tools, or JSON outputs | `auto` with the instruction, and tool input validated in code |
| Existing `strict: true` or `output_config.format` | No CMEK-related change | Remove both, and validate output in code |